**What Claude as a sign-in option does for a connector developer**

Claude as a sign-in option (beta, for remote MCP connectors with a Verified directory listing) merges signing up and connecting into one flow that finishes back in Claude. Developers gain new users, since Claude users can sign up from inside Claude. Sign-up drop-off falls, because people use their Claude account and skip creating a separate login. The connector meets people where they discover it, such as the directory or a suggestion in a chat. The same login option also works in the developer's app or website.